**Troubleshooting: a Claude Code sandbox list doesn't behave as written**

*Symptom:* a path or domain in a settings file has no effect on sandboxed commands, or the sandbox applies an entry that no `sandbox` block contains.

Claude Code builds its sandbox lists by merging them across the settings files a session loads, leaving out locked and excluded sources. When you edit a `sandbox.filesystem` list during a session, Claude Code applies the change to that running session, so look at the following causes.

**A managed-only lock is on.** `allowManagedReadPathsOnly` limits `allowRead` to entries that come from managed settings, the settings an organization deploys. `allowManagedDomainsOnly` does likewise for allowed domains.

**The entry lives in the repository.** Claude Code can ignore some entries in a repository's settings files in two situations: `allowManagedDomainsOnly` is `true`, or `allowUnsandboxedCommands` is `false` in managed settings or `--settings`.

**The file's source was left out of the session.** Check for the `--setting-sources` flag or the Agent SDK's `settingSources` option. For a source excluded this way, its `filesystem` entries, `Edit` rules, and `Read` deny rules don't apply to the sandbox.

**An unexpected entry came from a permission rule.** Claude Code copies certain rules from settings into the sandbox lists:

| Permission rule | Sandbox list |
| :- | :- |
| `Edit` allow | `allowWrite` |
| `Edit` deny | `denyWrite` |
| `Read` deny | `denyRead` |
| `WebFetch(domain:...)` allow and deny | `network` domain lists |

A blocked write with no matching `denyWrite` entry can therefore trace back to an `Edit` deny rule.